**An internal library already knows how to get the token**

A container leasing company issues gateway tokens through an older in-house service that needs several requests in sequence. A developer connecting the contract lookup agent, which runs on a self-hosted Claude Managed Agents server, has tried `client_id`, `scope`, `params`, and `auth` in the `exchange` block of the `oauth_exchange` supplier. None of them can express that sequence, although a company library handles it.

In this case `exchange` can be omitted:

```yaml
inference:
  credentials:
    supplier: oauth_exchange
    assertion:
      url: "https://app.example.com/assertion"
      auth: { type: bearer_file, token_file: /etc/callback/token }
```

The HTTP callback at `assertion.url` now does the whole job. It uses the library to obtain the access token and answers with status `200`, placing that token in the `assertion` field:

```json
{ "assertion": "<access token>", "reuse": "session" }
```

The server sends that value on to the model gateway.